**Spotting changes to Claude Science SSH and endpoint settings**

Suppose an organization changes its SSH hosts setting for Claude Science, or the scientific model endpoints setting for the standalone Claude Science desktop app. Each change is described by a before-and-after pair, `previous_value` and `current_value`, holding a boolean or null. In the Compliance API, search the `updates` array of `ClaudeOrganizationSettingsUpdated` activities: model endpoint changes use the type `claude_science_scientific_model_endpoints_enabled`, and SSH host changes use `claude_science_ssh_hosts_enabled`.